**May the loop switch models to save money?**

That question deserves a clear yes or no before iteration begins. When a team wants lower spend or quicker responses from its Claude app, a vague mandate leaves it unclear whether the strongest options are available. The same yes or no applies to adjusting `effort`, changing `max_tokens` and using caching. Together with the model, these API parameters are usually the biggest levers for such goals, and `/claude-api hillclimb` has each declared explicitly in or out of scope.